Marcus heads a training program and wants to see who is making artifacts with Claude. An organization-wide total per artifact type doesn't help him; he needs the numbers split by person, by group or by product.

The Claude platform's organization Analytics API supports this through the `group_by[]` parameter on artifact activity. Its allowed values are those of `AnalyticsArtifactGroupBy`:

```
AnalyticsArtifactGroupBy = "product" or "rbac_group_id" or "user_id"
```

A per-person view, for example, uses:

```
group_by[]=user_id
```

An `AnalyticsArtifactActivity` row normally covers one (`artifact_type`, `is_shared`) bucket on a given day. With grouping applied, each row is further split by the flat group keys, and its counts are scoped to that cut. Marcus should read a row grouped by `user_id` as that one user's activity in the bucket, and a row grouped by `rbac_group_id` or `product` as that group's or product's share.